**Must a system prompt be a list of blocks?**

*A tutorial I followed wrapped the Claude system prompt in a list of objects. Mine is one short sentence. Is all that ceremony mandatory in the C# SDK?*

It isn't. The `System` property on `MessageCreateParams` has the type `MessageCreateParamsSystem?`, a nullable union that accepts either a plain `string` or a `List<TextBlockParam>`. For a single sentence, the string is enough:

```csharp
System = "You answer questions about our product catalog.",
```

The list form looks like this:

```csharp
System = new List<TextBlockParam> {
    new() { Text = "You answer questions about our product catalog." },
},
```

Your tutorial may have used the list because a `TextBlockParam` can carry a `CacheControl` for prompt caching. When you do use blocks, write the concrete `List<TextBlockParam>` type, since an array literal won't convert.